**Q: The National Domestic Workers Alliance has an AI tool for its workers. Who decides which questions it answers and which go to a person?**

The product team discusses it with the worker council. The tool is Ask Aya, the AI support system that the National Domestic Workers Alliance (NDWA) built on Claude for nannies, house cleaners, and home care workers. In a Q&A with Anthropic, Laura Liibbe, NDWA's senior director of product, called guardrails one of the biggest topics NDWA discusses with the council from the product side. She framed the question this way: "what can we address with really solid information, and where does it need to be a human?" NDWA's council members are workers elected from its membership.